**I'm sending my plugin's files as separate multipart parts and the manifest isn't being found, even though `plugin.json` is definitely in the request. Why?**

The part's file name is the likely cause. When you upload individual files to `POST /v1/organizations/plugins` (Plugins API, Claude Enterprise organizations only), the file name on each part sets where that file sits inside the plugin. The manifest has to be sent as `.claude-plugin/plugin.json`. A part named only `plugin.json`, the base name with no directory, is not found as the manifest.

Give every part its full path within the plugin. If your tooling doesn't let you control a file's path, package the plugin as one `.zip` or `.plugin` archive and upload that instead.